**Q: We run launch reviews with the product-legal plugin. I assume we should also produce a feature risk assessment for every launch, to be safe. Correct?**

No. The `feature-risk-assessment` skill in Anthropic's claude-for-legal repository says that not every launch needs one and that most don't. It separates itself from the launch review in two sentences: "The launch review is broad. This is deep."

The skill is reserved for the 10% of launches where "PIA done, shipped" isn't the right level of scrutiny, a PIA being the privacy assessment of a feature. Its examples of issues that need more than a table row are a novel AI feature, a children's product, and something a regulator is actively looking at. For those, it produces a standalone assessment of the single issue.